Claude Tag, the way a team works with Claude in its channels and threads, needs to be installed in the team's workspace first. Installation is what allows it to join channels in that workspace. People who are responsible for setting Claude Tag up for others in their organization should begin with the admin setup guide.